**Q: I've never built an app that runs inside Zoom, and there are a bunch of sample repos. What order should I go through them in?**

The zoom-apps-sdk skill in the partner-built Zoom plugin (anthropics/knowledge-work-plugins repository) gives a three-step learning path for Zoom's official samples. Start with `zoomapps-sample-js`, which the skill calls the simplest and most up-to-date. Move next to `zoomapps-advancedsample-react`, the comprehensive sample, which covers In-Client OAuth (authorization inside Zoom without a browser redirect), Guest Mode and Collaborate (shared state across participants). After that, pick a specialized sample according to the feature you need: Layers, Serverless or Camera Mode. The skill marks the Layers and Serverless samples as stale and gives no status for the Camera Mode one.